# Three places where Claude API cost numbers come from

Cost optimization on the Claude API draws on three measurement channels, each suited to a different moment.

**Application logs.** Each API response carries `response.usage`, its record of token usage. An application that logs it can measure cost changes even when the organization's usage and cost reports are unavailable. For that reason, adding the logging to an application that lacks it is treated as a free win (a change with no quality cost) and shipped as its own diff.

**The eval runner.** A minimal eval is the least expensive way to clear a tradeoff lever such as effort, a budget or model choice. It consists of inputs, a judgment and a runner. The inputs are real requests, taken from production logs or written by hand, and frozen so that all configurations see an identical set. The judgment passes or fails each output. The runner script handles one configuration per invocation, stores each output together with its `response.usage`, and reports pass rate and cost per task. Looping the runner over configurations produces a sweep.

**Usage and cost reports.** These confirm savings after cutover, where the traffic is attributable. A before/after comparison is valid under four conditions:

1. Both periods come from the same API.
2. Both use the same bucket width (the time interval that data is grouped into).
3. Both ends fall on bucket boundaries.
4. `ending_at` is at or before a `data_refreshed_at` value that you have already seen.

Same-day questions need extra care. A Console organization can compare today's tokens by reading `usage_report/messages` with hourly buckets for both sides. No legacy report holds today's dollars. Those come from `/analytics/cost`, and only once its `data_refreshed_at` covers both sides of the comparison.